**Worked example: taking apart a rejected `anthropic-beta` request over raw HTTP**

Suppose a client calls the Claude API's Messages endpoint and puts a name that is not valid in `anthropic-beta`, the header that turns on experimental (beta) features:

```http
POST /v1/messages
Authorization: Bearer YOUR_API_KEY
anthropic-version: 2026-10-21
anthropic-beta: invalid-beta-name
content-type: application/json
```

The answer has HTTP status `400` and this JSON body:

```json
{
  "type": "error",
  "error": {
    "type": "invalid_request_error",
    "message": "Unexpected value(s) `invalid-beta-name` for the `anthropic-beta` header. Please consult our documentation at platform.claude.com/docs or try again without the header."
  },
  "request_id": "req_011CcnGfC9fELffo2EALu4Wd"
}
```

Start at the outer level, which holds three keys: `type`, `error` and `request_id`. The outer `type` says only that the body is an error. The category sits one level down, in the `type` field of the `error` object, and for a bad beta value it is `invalid_request_error`. The `request_id` is a sibling of `error` and is not nested inside it, so code that looks for it within the `error` object finds nothing.

Next comes `message`. It quotes the refused value between backticks, here `invalid-beta-name`, and offers two ways forward: consult the documentation at platform.claude.com/docs, or repeat the request with the header left off.

One thing the body leaves open is the cause. The Claude API gives this same `400` when the name is correct but the calling organization has no access to that beta. In this example the name is plainly wrong, but a real rejection could have either explanation, and the status, error type and message wording do not separate them.